**Retiring a home-made sleep tool**

An architect's assistant runs daylight simulations that last several minutes. To keep Claude from checking on the job over and over, Farid wrote his own custom tool named `wait` that pauses for a while.

The Claude API has a dedicated wait tool, part of async tools, that gives Claude a way to wait for a slow custom tool's result on models that support the feature. Its smallest entry in `tools` has two fixed values:

```json
{ "type": "wait_20261101", "name": "wait" }
```

`type` is always `wait_20261101` and `name` is always `wait`. Two fields are optional: `max_wait_seconds`, the longest one wait can last, and `cache_control`, which works as on any tool.

Farid's own `wait` doesn't count as the wait tool, and `tools` can't hold both, so he renames or removes it. He declares the entry on the first request and keeps it on every later request that sends `tools`.